Scheduled tasks in Claude Code are triggered by a schedule that you set. They can run in the command-line interface (CLI), in Desktop, or in the cloud, and the setup is to pick a frequency. They are one of the ways to get work done while away from your terminal, and they are best for recurring automation such as daily reviews.